**API uploads and publishes under content scanning**

Content scanning in Claude Enterprise checks plugin versions, and while it is on, the origin of a new version determines how an unpinned organization-owned plugin serves it. Unpinned means `served_version_pinned` is `false`. A version uploaded through the Plugins API is normally served at once. One that a member or an administrator publishes into the plugin is served and pinned when the publish goes through. Serving at once carries a risk: members can be left without the plugin during the scan and after a failed one.